The executive sponsor, in the rollout described by Anthropic's article "The path to an AI-native SDLC," covers engineering, security and assurance. This person is the directly responsible individual (DRI) for priorities and agrees to one approach for all teams. The role comes first in the article's list of owners that most organizations need when moving toward an AI-native software development lifecycle (SDLC).